One full business cycle, typically a week for B2B (business-to-business) marketing, is the shortest time a test should run, and it should not be stopped early. Two things need settling in advance: the metric that defines success and the sample size required. Clean results also depend on changing a single variable at a time. These rules are among the testing best practices in the performance-report skill of Anthropic's Marketing plugin.